**Frequently asked questions: what happens to data in Claude Managed Agents?**

*Where is the product available?* Claude Managed Agents is in beta on the Claude API, Amazon Bedrock, Claude Platform on AWS, and Claude Models on Google Cloud (Anthropic managed). Its beta header is `managed-agents-2026-04-01`, and session review and monitoring are part of that beta.

*Does a session's history expire?* No. A session is a stateful resource, and its history, the record of its events, stays until you delete the session. Archiving a session leaves the history in place.

*Can I delete a session and still have its events?* Only if you first copy them to your own logs with the events API. A session in the `running` state cannot be deleted.

*How long does the sandbox last?* Sandbox state is kept for 30 days, counted from the moment the sandbox is created. If you run a self-hosted sandbox, the copies of tool inputs and outputs on your own infrastructure are yours to retain or delete.

*Which files go away with a deleted session?* The files that the session produced go with it, so download any that you want beforehand. Files that you uploaded remain, as do memory stores and vaults. Each of those needs its own deletion.

*Is Zero Data Retention (ZDR) available?* Managed Agents is not currently eligible for ZDR, with one exception: self-hosted Managed Agents under Legacy ZDR. It is also not currently eligible for HIPAA Business Associate Agreement (BAA) coverage.